An internal admin portal mirrors a company's Claude Managed Agents resources in its own database. Its notification handler always looks up the resource named in the payload, and that step fails whenever someone removes a resource for good.

Fetching on receipt is the normal pattern for Managed Agents webhooks, because payloads hold only the event type and resource IDs. Deletion events are the exception: no object is left to fetch, so the handler treats the event itself as final. This applies to these `data.type` values:

- `session.deleted`
- `vault.deleted`
- `vault_credential.deleted`
- `agent.deleted`
- `deployment.deleted`
- `environment.deleted`
- `memory_store.deleted`

For these, skip the lookup, mark the local row deleted using the ID in the payload, and return a 2xx. Delivery order is not guaranteed, so a `.deleted` event can arrive before the `.archived` event for the same resource.